A layout glitch in Dmitri's travel app only shows up on the seat map, five screens into a booking. He has been writing long step-by-step directions so that Claude can find its way there.

There is a shorter route in Claude Code Desktop's iOS Simulator pane, a public beta on macOS that shows the app on a simulated iPhone or iPad. Dmitri and Claude drive the same device, so his taps change the app state that Claude sees. He clicks through the booking until the seat map is on screen, then asks Claude to check it.

The sharing cuts both ways, because a stray tap also alters what Claude observes. When the **Claude is using this device** badge appears above the screen, Claude is driving, and he should wait for the badge to clear before tapping.